**My exported SVG came out black. Am I right that svg-export in Claude's SVG Logo & Icon Maker plugin is meant for that problem too, and not only for new drawings?**

You are right. The description of `svg-export`, one of the two components of SVG Logo & Icon Maker in the Claude marketplace, names an exported SVG that came out black as a case for using it. Its other stated use comes earlier in the work: before drawing or converting an SVG that has to end up as a PNG, PDF or EPS file. The examples given for such graphics are a logo, icon, badge, sticker, label, sign or diagram.